**Troubleshooting questions for agentpolicy operators**

These answers concern agentpolicy, the tool in the openshell-policy reference of anthropics/claude-quickstarts that controls NVIDIA OpenShell sandboxes for Claude Managed Agents sessions.

**Why did `agentpolicy stop` delete a sandbox?** Its agent had killed the sandbox's main process. OpenShell 0.1.2 reports success when asked to stop such a sandbox but leaves it running, so deletion is used.

**Can that same act affect anything else?** It can hold up shrink, the step that lists unused grants for removal. The sandbox is replaced under its old name, the audit collector cannot pick up the previous stream, and the evidence has a gap. Shrink errs toward keeping access and refuses the profile for a window. After reading the `audit_gap` entries, an operator can pass `--allow-missing-evidence`.

**Why does shrink want to remove a grant added yesterday?** It has no notion of a grant's age and counts uses by rule name over the window. New grants, and grants that promote renamed to avoid a taken name, show no use. Read the diff before accepting it.

**What does a non-zero exit from `stop` mean?** At least one step failed, the output names it, and the other steps ran anyway. If the disk was full, the sandboxes were halted, but a message in capitals says the dispatcher will continue serving those sessions until the stop can be written.

**Why is a work item stuck in `stopping`?** The API handed out a session covered by a stop and it was refused. Nothing frees the item by itself. `agentpolicy resume` force-stops it and sends `user.interrupt`, which closes the refused tool call and lets the next message run. `stop`, `resume` and the reviewer make these calls with the operator's credentials from `ant auth login` or `ANTHROPIC_API_KEY`, and lacking them they finish the rest and state what was skipped.